A recipe app's backend signs in to the Claude API with tokens from the company's identity provider. Every attempt returns `401 authentication_error`, although the provider address registered with Anthropic looks right at a glance.

Workload Identity Federation demands more than a resemblance. During the token exchange, the JWT's `iss` (issuer) claim must equal the registered `issuer_url` exactly. The comparison is byte for byte, so a trailing slash on only one side, or a different scheme, causes the denial.

With the token in a shell variable named `JWT`, this command prints the claim:

```bash
jq -rR 'split(".")[1] | gsub("-";"+") | gsub("_";"/") | @base64d | fromjson | .iss' <<< "$JWT"
```

The developer puts that output next to `issuer_url` and checks the scheme and the final character. The response message says only `Authentication failed`, so it will not point out the difference.